**Is there a separate command for listing a directory?**

No listing command exists among the four that Claude's text editor tool supports in the Claude Messages API. When Claude wants to know what `src/` contains, it sends the command that it also uses to read `primes.py`:

```json
{
  "type": "tool_use",
  "id": "toolu_02B19r91rw91mr917835mr9",
  "name": "str_replace_based_edit_tool",
  "input": {"command": "view", "path": "src/"}
}
```

Changing the input to `{"command": "view", "path": "primes.py"}` turns it into a file read. An implementation therefore handles both kinds of path under one command, `view`.